# Troubleshooting: The First Claude API Request Works, but the App Goes No Further

**Symptom.** A developer finished the Claude Platform quickstart, sent Claude one question and printed the answer. The real project, a language-practice tutor, needs back-and-forth dialogue and standing instructions, and the one-question script offers neither.

**Cause.** Nothing is broken. The quickstart has a narrow goal: one request, made with cURL, the `ant` CLI or a short program that uses an Anthropic SDK. It then recommends the Messages API patterns as the next subject to learn, because every Claude integration uses them.

**Fix.** Match each gap in the tutor to a core Messages API pattern. The "Using the Messages API" guide teaches these three, along with other core patterns.

| Gap in the tutor | Pattern to learn |
|---|---|
| The student replies and the lesson must continue | Multi-turn conversations (exchanges that span several messages) |
| The tutor needs the same instructions throughout | System prompts (instructions set by the developer) |
| The app must know why a reply ended | Stop reasons (the reported cause of a response ending) |

**If the gap is not in the table.** Some needs belong to Claude's wider capabilities on Claude Platform. Tools, context management and structured outputs are three of them, and there are more. The Features overview is the place to browse them all.

**Order of work.** The quickstart places that wider exploration after the basics feel comfortable. For the tutor, this means getting a continuing conversation working through the Messages API first, then checking whether structured outputs, tools or context management fit a remaining requirement.